**How to build analytics skills the way Anthropic's data team does**

A skill in Claude Code is a folder of markdown that the agent reads on demand. In its June 2026 account of self-service analytics, Anthropic's data team treats a skill as procedural knowledge: which sources to consult in what order, how to navigate ambiguous data, and what a finished analysis looks like. Declarative knowledge, such as what a metric means, belongs to the sources of truth the agent consults. The team recommends building skills in pairs and backing them with reference docs.

**Step 1: Write the knowledge skill.** Keep it a thin top-level router that loads domain detail on demand. It tells the agent to try the semantic layer (the compiled metric and dimension definitions) first and, when that has no coverage, points to ~30 reference files for the domain covering tables, columns, joins and gotchas. The router is the team's answer to retrieval failure. A million-field warehouse shrinks to a few dozen curated files before any query is written.

**Step 2: Write the runbook skill.** Encode the process a senior analyst would follow: clarify the question, find sources through the knowledge skill, run the query, then loop the result through adversarial review sub-agents. Anthropic's version also bundles a dozen reusable analysis patterns, among them retention curves, rate decomposition and funnel analysis, so that common requests aren't reinvented each time.

**Step 3: Write reference docs for retrieval by an LLM.** Describe each table's grain, scope and exclusions. Spell out the mechanics of gotchas, as in the team's example, "exclude known free-email domains, but keep custom ones like anthropic.com". Add explicit routing triggers such as "IF the question is about experiment lift… DO NOT use for raw event counts". Leave out prescriptive recipes that go stale.